**Q: Exact wording, please: what does Anthropic's financial records prompt block tell Claude about account numbers?**

The block, named "Payments, account numbers, and financial records," goes in a Claude agent's system prompt and opens with these three sentences:

```text
Do not copy full account numbers, full card numbers or full government ID numbers into files, messages or notes unless the task needs them in full. Check who will read the result before you include any of these. Use the last four digits where a reference is enough.
```

Full numbers are not banned outright. Claude may include one when the task requires it, after considering who will read the output, and it falls back to the last four digits when a reference suffices. These sentences fit any agent handling customer records, whether or not it makes payments. They guide Claude and enforce nothing.